**Q: Package installs in Claude Science work fine at the office, but they fail when I take my laptop home. We use our company's package mirror. What's going on?**

Check whether your laptop can reach the mirror from home. In the Claude Science virtual machine on your own computer, installs fail when the saved package mirror can't be reached. Being off your organization's VPN is one example of how that happens, and it fits what you describe.

If the mirror is only reachable over the VPN, connect to the VPN and ask Claude to try the install again.